A graduate student studying a messaging library keeps writing "exposed" in his notes and realizes the word covers several different situations. The Early Reachability Audit in the Claude Security plugin for Claude Code offers a sharper scheme. It classifies every code path by the boundaries it is reachable before, and calls such a path "early" against that boundary.

There are three boundaries. Authentication is the code point where the peer's identity is established. Interaction concerns code that runs on receipt of attacker-controlled input with no action by the victim. Protocol state concerns a message type that the protocol permits only after a transition but that the implementation processes earlier. All three yield inventory, meaning sensitive or complex early code ranked for audit attention. The student can replace "exposed" with the boundary or boundaries each path is early against.